**Firewall rules that never touched the searches**

A vintage-camera price guide runs its agent's sandbox on company machines behind a strict firewall, and its developer is surprised to see auction listings from unwanted sites in the agent's research.

In Claude Managed Agents (beta, header `managed-agents-2026-04-01`), the `web_search` and `web_fetch` tools run on Anthropic's servers. Self-hosted environments do not limit them, and neither does a cloud environment with `unrestricted` networking.

The control that fits is on the tool itself. On the tool's entry in the agent toolset, set `allowed_domains` or `blocked_domains` to restrict it further; for the price guide, `blocked_domains` would hold the unwanted auction sites. The Java and PHP SDKs spell these fields `allowedDomains` and `blockedDomains`, while C# and Go use `AllowedDomains` and `BlockedDomains`.